Expired and nearly expired access tokens need no separate refresh step when a script reads them from the `ant` CLI. In either state, the CLI refreshes the active profile's token and only then writes it out for use in a Claude API request. This refresh-then-print behavior is part of the command that outputs the token, `ant auth print-credentials --access-token`.